**Q: EFS setup on Claude Platform never offers to link one of our organizations. No explanation shown. What now?**

Contact Anthropic support: https://support.claude.com/en/articles/9015913-how-to-get-support. That's the route when both things are true: the Verification Portal's setup prompts for Enterprise Frontier Safeguards (EFS, in beta) leave out an organization that you need, and they give no reason for leaving it out.

The missing link has to be resolved if that organization is meant to use EFS, since on Claude Platform an organization has no access to EFS until it's linked to your company in the portal. Submitting a second application isn't the fix. A company applies once, and one that has already applied shouldn't apply again.